**An error response after a write that may have succeeded**

Can a project tags write fail and succeed at once? From the caller's side, yes: the Claude Admin API may have put the change in place and still returned an error. Sending an identical request a second time is safe here, since the outcome matches what a single request produces. This applies to `POST` requests in the project tags beta that come back with status `503`.